**Q: Quick check before I write my audio code: raw audio in the Zoom Video SDK for Windows is 16-bit signed PCM, right?**

Correct. The Windows API reference in the Zoom plugin, a partner-built Claude plugin in `anthropics/knowledge-work-plugins`, describes `AudioRawData` as PCM audio samples in 16-bit signed form. Four methods describe the data. `GetBuffer()` returns the PCM sample buffer as a `char*`, and `GetBufferLen()` gives that buffer's size in bytes. The sample rate, in Hz, comes from `GetSampleRate()`. For the channel layout, `GetChannelNum()` returns 1 for mono or 2 for stereo. The length, sample rate and channel count are each an `unsigned int`.